**Where a Compose stack keeps agent files**

Running `docker compose down -v` on a self-hosted Claude Managed Agents stack wipes the files stored through the Files API (preview), because it removes the volume that holds them. That volume is named `files`. The stack stores files there when its file store is a directory at `/srv/files`, a setup that requires 1 GiB of spare memory on the host. The setting is `files.store` in `compose.config.yaml`:

```yaml
files:
  store: {backend: directory, directory: {path: /srv/files}}
```